# Launch checklist for agents that use memory on self-hosted workers

Work through these items before sending real traffic to Claude Managed Agents sessions that attach memory stores on a self-hosted environment. A memory store is a set of memories that your worker downloads into the sandbox as files and syncs back.

- [ ] **The beta status is accepted and the header is set.** The feature is in beta for all models, runs on the Claude API through Managed Agents, and requires `managed-agents-2026-04-01` as the beta header.

- [ ] **The HIPAA status is on record.** Managed Agents is not eligible for HIPAA. No sub-feature differs, so memory stores in self-hosted sandboxes are not eligible either. The published data-handling status, for HIPAA and for zero data retention alike, applies to `/v1/agents`, `/v1/sessions` and `/v1/environments`.

- [ ] **Each agent's tools match its read-only stores.** For a store attached with `access: "read_only"`, ask whether the files in the sandbox must stay as downloaded. If they must, turn off the `bash` tool for that agent, and confirm that none of its custom tools or MCP servers writes to the sandbox's filesystem.

- [ ] **Someone reads the worker's log.** With `access: "read_write"`, a memory can change in both the store and the sandbox between two syncs. When the worker then keeps the store's version, the agent's edit or deletion disappears although the tool call reported success. The agent is never told, so a warning in the worker's log is the only evidence.

- [ ] **Application logic does not treat a tool result as proof of storage.** A successful `write` or `edit` shows that the local file changed, not that the change will survive the next sync.